**Configuration relaunch window** is a setting on the **Telemetry & updates** page of the Enterprise Admin Console, which hosts Claude Desktop 3P configuration. It changes the 24 hours that Claude Desktop users have to relaunch after a configuration change that needs a relaunch. The setting accepts a value from 0 to 336 hours. With 0, the app requires the restart as soon as it sees the change.